Claude Managed Agents runs any agent built on Claude Platform, Anthropic's API, as a service hosted by Anthropic. It provides long-running sessions, scoped permissions and full execution tracing. Platform and scientific computing teams are its primary users in life sciences, according to Anthropic's Claude Science product guide. As an example, the guide describes a Literature Surveillance agent that monitors PubMed and ClinicalTrials.gov for competitive readouts across a portfolio.